**I help maintain an MCP SDK. Do we have to fill in default TTL and cache scope values to be compliant?**

That is optional. Under SEP-2549, the Model Context Protocol proposal created 2026-04-09, SDK maintainers can choose to add defaults for the TTL (`ttlMs`, the milliseconds a result stays fresh) and for `cacheScope` (`"public"` or `"private"`, who may cache the result) to simplify adoption. Compliance doesn't depend on it. For anyone building a server, this means the proposal doesn't guarantee that an SDK supplies these values, while the server MUST still provide `ttlMs` on results such as `tools/list`, and `cacheScope` is required as well. The SEP preserves the accepted design only, so the current MCP specification decides today's requirements.